The Claude Partner Network was launched by Anthropic in March 2026, alongside a $100 million investment. Anthropic describes the launch as support for its goal of being the leader of AI enablement. In June 2026 the company followed it with a Services Track, intended to help enterprise buyers find the right firms to put Claude to work inside their business.